Access for an AI agent in Asana can be narrow. "You could choose to grant access to a specific set of projects versus everything, or a specific set of documents, or a combination of documents and apps," said Chief Product Officer Arnab Bose, who described Asana as "a contained work surface." An agent's permissions are recorded together with its name, purpose, users, administrators, instructions, skills, and integrations in one place, the profile page that each Asana agent has.